# Study Notes: AI Agents Beyond Engineering

**Theme.** Anthropic's article "How enterprises are building AI agents in 2026," dated December 9, 2025, reports that coding led adoption of AI agents but that their impact reaches past engineering. It offers three kinds of support, which these notes keep apart.

**Survey evidence.** In the survey that Anthropic and the research firm Material ran for the 2026 State of AI Agents Report, data analysis and report generation (60%) and internal process automation (48%) ranked among the highest-impact use cases. Looking forward, 56% of organizations planned to put agents to work on research and reporting over the next year.

**Company evidence: data.** L'Oréal is the article's retail-sector example. According to Anthropic, the company achieved 99.9% accuracy on conversational analytics. As a result, 44,000 monthly users can query data directly and need not wait for custom dashboards.

**Company evidence: legal work.** Thomson Reuters uses Claude to power CoCounsel, its AI legal platform. Anthropic reports that lawyers who used to spend hours on manual document searches can now access 150 years of case law and 3,000 domain experts in minutes.

**Anthropic's forecast.** The company said coding had served as the proving ground for agents and was only the start. It named four areas of expansion: research, customer service, financial planning and supply chain operations. Its prediction was that organizations building expertise now will capture disproportionate value as the technology matures.